Version 0.1.0 of the Anthropic C# SDK, released on 2025-10-27, added several client conveniences. It introduced streaming methods and basic support for paginated endpoints. For unions, which are types that hold one of several variants, it added switch and match helpers as well as implicit casts. Enums gained implicit conversions. Callers were also allowed to omit the params object, provided that all of its parameters were optional.